`tool_reference` is the reference type that points a `tool_addition` or `tool_removal` block at a tool declared in the request's `tools` array. It goes in the block's `tool` field as part of mid-conversation tool changes, a beta Claude Messages API feature. The `name` has to match a declared tool. Otherwise the request returns a 400 error, and on the Claude API `error.details.error_code` is set to `tool_reference_unresolved`.

```json
{
  "type": "tool_removal",
  "tool": {"type": "tool_reference", "name": "get_weather"}
}
```